Two exceptions stand out when four current Claude models are compared on thinking. One model starts at `high` effort on the Claude API while the other three start at `medium`, and that model is Claude Fable 5.2. One model has adaptive thinking, where the model chooses its own amount of thinking, without the "always on" label, and that is Claude Haiku 5.5. Claude Opus 5.6 and Claude Sonnet 5.6 pair always-on adaptive thinking with `medium`, and Claude Fable 5.2 is always on too.